**Q: I'm curious how a marketer with no coding background got a Figma plugin working. Did Austin Lau at Anthropic have to learn the Figma API himself first?**

No, he handed that part to Claude Code. When Lau, a growth marketer at Anthropic, built his Figma plugin for producing ad creative variations, he pointed Claude Code to the existing Figma API docs. Claude used that documentation to conduct its own research and then built a prototype for him to experiment with. According to Anthropic's January 26, 2026 article about his work, that prototype barely worked, but it was enough to prove the concept he had in mind, and it eventually led to a functional product. The finished plugin lets him paste headline copy and generate dozens of ad variants with a single click.